A prototype that only ever runs on its author's laptop has a simple answer to the question of how it should authenticate to the Claude API. The deciding factor is the place where the code executes, and here that place is the developer's own computer. If the prototype builds its HTTP requests by hand, it can get an access token by the same route. That route is signing in with the CLI, the `ant` command-line tool:

```
ant auth login
```